**Q: I thought a personal Outlook.com account would be read-only in Claude. Can it really change things?**

Yes. On Free, Pro, Max, and Ultra plans, a personal Microsoft account connected through the Microsoft 365 connector gives Claude both read and write abilities in two services.

* **OneDrive**: Claude can search your own OneDrive, including shared items you've added to it, and can create, update, move, rename, and delete files.
* **Outlook**: Claude can search your email and calendar, draft, send, and organize email, move messages to Deleted Items, manage calendar events, and send invitations to attendees.

Be aware that in some settings, such as **Auto**, Claude can send mail and change files without asking first. Set up approval of changes in Microsoft 365 before starting if you want to confirm each one.